**Q: Running long jobs on Claude Haiku 5.5. Does the API tell it how many tokens are left, and if not, how do I give a model a limit to work against?**

Claude Haiku 5.5 doesn't get those updates. Context awareness tags, which the Claude API injects to report a model's total and remaining context window, go only to Claude Sonnet 4.5 and Claude Haiku 4.5. No other model receives them.

The feature for giving a model an explicit budget is task budgets. Two conditions apply: task budgets are in beta, and they work only on models that support them. Check that your chosen model is supported before you plan around the feature.